After each customer call, a sales engineer spends her evening on follow-up chores: noting what the customer wished the product could do, filing tickets for engineering, updating the customer record, and forwarding complaints to whoever owns that area. Circleback, the Claude-powered meeting intelligence platform, offers custom automations that cover these jobs. Anthropic's case study lists four things they do: identify feature requests, create Linear tasks, update CRMs (customer relationship management systems), and route product feedback to the right teams. The Circleback team said Claude's instruction following gave them the precision automated workflows need; the platform integrated Claude Haiku 3.5 and Claude Sonnet 4 when the case study was written.